The OAuth `state` parameter should always be validated in a Zoom App, says the zoom-apps-sdk skill of the partner-built Zoom plugin, and the reason is to prevent CSRF (cross-site request forgery) attacks. The skill lays out three steps: generate a cryptographically random state value, store that value, and verify it when the OAuth callback comes in.